# What the Gong connector gives Claude Tag

Claude Tag, where members address Claude as @Claude in their organization's channels, can be connected to Gong. Once an admin has set up that connection, Claude can pull call summaries and deal context from Gong in any channel where the connector is on. The connection serves go-to-market use cases.

Claude reaches Gong under its own identity. It authenticates with a credential created for it, and it does not borrow the credential of a person, including the person who asked the question.

The connection is a direct one to Gong's HTTP API. Two other kinds of integration are easy to confuse with it. One is an MCP server, and the other is a personal connector that a member adds to claude.ai. The Gong connector for Claude Tag is neither of these.

A connector that calls an HTTP API supplies access, and Claude also needs to know how to make the calls. That knowledge comes from the Gong plugin in Anthropic's plugin marketplace, which should be paired with the connector. An admin adds it on the Claude Tag **Skills and plugins** tab at claude.ai/admin-settings/claude-tag?access=plugins.

The remaining piece is how the credential gets attached to requests. A component called the Agent Proxy injects it at the network boundary, which lies outside the sandbox.

In summary, the connector holds Claude's own Gong credential, the plugin teaches Claude how to call the API, and the Agent Proxy adds the credential at the network boundary.